To work out why a Zoom REST API token is being rejected, a developer can run five checks in order. First comes the type of OAuth app, and second whether the `me` keyword is being used according to its rules. The third check is whether the scopes fit the endpoint, the fourth covers expiry and refresh, and the last establishes which account and app the token came from. This sequence is laid out in the Token + Scope Playbook of the partner-built Zoom plugin in Anthropic's knowledge-work-plugins repository.